Opus 4.5, a Claude model from Anthropic, was called "an incredible model and a great choice for computational biology" by a customer quoted on Anthropic's Claude for Life Science Teams page. The customer named three strengths, saying that Opus 4.5 is excellent at coding, at reasoning about biology and at understanding scientific figures. The judgment is the customer's own and concerns that model version.